An AI agent that needs to send and receive email can be given its own inbox through a connector in the Claude marketplace. The inbox is created on demand, by the agent or by the user in Claude, and sending, receiving, replying and forwarding are then carried out entirely as tool calls, with drafts, attachments and whole-thread context included. The connector that does this is AgentMail, whose tagline reads "Email inboxes for AI agents."